**Q: How can I tell whether the commands that Claude Code runs are able to read my login files?**

Run `/sandbox` inside Claude Code:

```
/sandbox
```

Claude Code 2.1.361 (January 6, 2027) improved that command in two ways. It now says when files are open to commands, and it names the login files that commands can read. The second improvement answers your question directly, because the readable login files are identified by name.

If `/sandbox` doesn't show this information, check your installed version with `claude --version`, since both improvements arrived in 2.1.361.